# Troubleshooting background work and searches (Claude Agent SDK for TypeScript)

**A background task's `output_file` is missing after the session ends.**
Check whether the session uses `persistSession: false`. Version 0.3.354 changed that setting to remove a background task's `output_file` when the Claude Code process exits normally. Read the file while the session is still running.

**A command that begins with a long `sleep` now runs, and it keeps going past its timeout.**
This is the behavior that 0.3.349 introduced. Such commands had been blocked before; that release let them run. It also changed what happens at their timeout: they move to the background instead of being stopped.

**Two clients share a session, and one of them displays the wrong task's output.**
Match replies by identifier. Version 0.3.347 added `task_id` to the `get_task_output` control response so that clients sharing a session can tell which task a reply belongs to.

**A Grep or Glob search reports `timedOut` although little time passed.**
Version 0.3.354 widened the flag: `timedOut` is also true for a search that was interrupted. The same release added `stoppedByMessage` to Grep and Glob output, for the case where a new message stops the search. A host that labels every `timedOut` result as "too slow" will mislabel interrupted searches on 0.3.354, so look at `stoppedByMessage` before choosing the text to show.